**Q: Our reviewers want the coding agent to say what it's about to do and recap its edits. Right now, on Claude Sonnet 4.6 at `low`, it just acts and says "done." Is something broken?**

Nothing is broken; that is typical of low effort during tool use. The effort parameter (`output_config.effort` in the Messages API) affects the explanations around tool calls as well as the calls themselves. On Claude Sonnet 4.6 and other models that support effort, lower levels tend to skip the preamble, go straight to action and finish with a terse confirmation. Higher levels might explain the plan before acting, give detailed summaries of the changes and write more comprehensive code comments. Raising the level makes the behavior your reviewers want more likely, and it spends more tokens.